Before a planning meeting, the lead engineer of a theatre company's rehearsal app sketches a move of everything into Claude Managed Agents. One screen gives her pause. When a stage manager asks where a prop first appears, the app highlights the exact line of the script that proves it.

That highlight depends on citations, the feature that returns the passages backing each claim Claude makes about a document. Citations are not available in Managed Agents. They are offered through the Messages API at `/v1/messages`, on every model. The script screen therefore stays on the Messages API, as in this Python SDK call:

```python
client = anthropic.Anthropic()

response = client.messages.create(
    model="claude-opus-5-6",
    max_tokens=1024,
    messages=[
        {
            "role": "user",
            "content": [
                {
                    "type": "document",
                    "source": {
                        "type": "text",
                        "media_type": "text/plain",
                        "data": "Act One. Nora enters carrying a lantern.",
                    },
                    "title": "Rehearsal Script",
                    "citations": {"enabled": True},
                },
                {"type": "text", "text": "When does the lantern first appear?"},
            ],
        }
    ],
)
```

For plain text, each citation has type `char_location`, with `start_char_index` and `end_char_index` values that can drive the highlight.